# Design note: checks before sending thinking-off requests to the Claude API

Our request builder lets callers turn off Claude's up-front thinking by setting `thinking.type` to `"disabled"` or, for Claude Sonnet 5.5, `"between_tools"`. Three mistakes each return a 400 `invalid_request_error`, and the builder should catch them first.

**Strip companion fields.** With either off value, the `thinking` object carries only `type`. The valid shapes are `{"type": "disabled"}` and `{"type": "between_tools"}`. The builder drops `display`, `budget_tokens` and `block_binding` when a caller selects one of them.

**Hold effort steady.** Effort is the level in `output_config.effort`, and a per-message effort change sets it within a conversation. A change to another level while thinking is off can return this error:

```text
messages.{i}: output_config.effort '{level}' differs from the '{current}' in effect before it; effort cannot change when thinking is disabled on this model. Use effort '{current}', or enable thinking.
```

The builder either removes such a change or moves the request to adaptive thinking with `{"type": "adaptive"}`.

**Never send `"disabled"` to Claude Mythos Preview.** That model always thinks, and it responds with this message:

```text
"thinking.type.disabled" is not supported for this model. Thinking defaults to adaptive mode when not specified; use "thinking.type.enabled" with "budget_tokens" for extended thinking.
```

For Claude Mythos Preview, the builder turns a caller's "off" choice into a request with no `thinking` parameter and a lower effort level.